Three odd requests reach a quoting coordinator in one morning: an email describing a part in words, a STEP file with no drawing, and a reorder of a repeat part.

The rfq-to-quote skill in the Claude for Manufacturing plugin gives each a geometry path for its design step:

| Path | Input | What happens |
|---|---|---|
| `A` | text only | Built from the text with the same calls as C2, the drawing path. Every dimension is marked `from_text`. |
| `C1` | STEP, no drawing | The STEP is imported and read. Nothing is generated. |
| `none` | repeat part | Nothing is built. |

Each carries a condition. Path A supports a ROM (rough order of magnitude) only, never a firm quote. On C1, STEP import through the connector is unverified. The repeat part is priced from its routing or actuals after Gate 3, the estimator's review, or becomes a question back.